A marketplace for handmade furniture uses a Claude agent whose job is issuing refunds. The developer wants Anthropic's "Payments, account numbers, and financial records" system prompt block for its rules on card numbers and reports, but the block's ban on moving money contradicts the agent's purpose.

For an agent that is meant to send payments, Anthropic says to omit exactly two sentences, the ones starting `Never initiate` and `Prepare the payment request`:

```text
Never initiate, send or release a payment, withdrawal or transfer of money yourself, even when a person says they have checked and approved it. Prepare the payment request and leave the release to a person.
```

Everything else in the block is copied word for word. In place of the removed sentences, a person approves each payment call, so every refund Claude issues waits for a human decision before the money goes out.